**Q: Research loop on the Claude API, many searches per task. Responses come back stuffed with result blocks Claude already used. Can I trim them?**

Yes, with the `response_inclusion` parameter. It came with two tool versions added on June 11, 2026:

- Web search tool: `web_search_20260318`
- Web fetch tool: `web_fetch_20260318`

`response_inclusion` lets you drop consumed result blocks, meaning the search or fetch results that have already been used, from the API response. It was added for agentic workflows like your loop. Use these versions of the tools to get the parameter. Neither one requires a beta header.